**Nervous question: if I send a setting the new model can't use, does my Managed Agents agent end up half updated, or is the setting silently dropped?**

Neither happens. When a model update in Claude Managed Agents (beta) contains a setting that the new model doesn't support, the API answers with a 400 error and the agent stays as it was. The settings in question sit in the agent's `model` field beside the model ID: `effort`, `speed` and `inference_geo`. Remove or change the unsupported setting and send the update again, still including the settings you want to keep, because an update to a new model resets each one it leaves out.